**If we skip the middleware, whose job is it to keep a paused Claude answer going? And does using the middleware spare us any prep work?**

Without the SDK's automatic resuming, the job belongs to your application. With Resumable Messages (beta), your code sends a request that enables the feature, takes the resumption token from each paused response, and returns that token in a new request. It repeats this until the turn ends.

Switching to automatic resuming, such as `BetaAutoResumeMiddleware` in the Python SDK, removes that loop but leaves the preparation in place. In both modes, confirm your credentials, learn the rules of your cloud platform if you run on one, and set any whole-request client timeout to the server timeout or higher. SDK users should also learn the rules for the SDK helpers first.